**Is there an undo in Claude Code? I pasted something several prompts ago and our org's hook is rejecting my requests.**

Yes, `/rewind`. Your Claude Enterprise organization's Inference hooks send the full conversation to its AI security server, so the pasted content travels with every later request until you roll back past it.

1. Run `/rewind`.
2. Select the prompt that first brought the denied content in, which may be earlier than your most recent prompt.
3. Choose **Restore conversation** if Claude Code asks.
4. The prompt returns to the input field. Edit it to drop the content, or clear it.

If you'd prefer to begin again from nothing, `/clear` starts over.